A campground-reservation agent uses a weather-service token in its scripts and a separate login for a calendar MCP server. The developer currently pastes both into a file that the scripts can read, and wants them out of reach.

Vaults in Claude Managed Agents (beta) keep secrets outside the sandbox. The two credential types differ:

| Type | What sandbox code gets | What limits it |
| --- | --- | --- |
| Environment variable credential | A placeholder | The hosts the credential allows, its injection location, and the environment's allowed hosts |
| MCP credential | Nothing; it never enters the sandbox | The MCP server URL it is for |

The weather token becomes an environment variable credential that allows the weather host. The calendar login becomes an MCP credential for that server's URL. Neither step narrows the keys' permissions, which must be limited at the issuing services.